A commit message that names both the evaluated flow and its baseline score is the last of three pieces of work that put a Claude app's eval into a repository. Before it come staging the files and writing the `.gitignore` lines, which for the recommended option are `**/traces/`, `report.html`, `state.json` and `trajectory/`. This sequence closes out `/claude-api build-eval` in the claude-api skill whenever the user has chosen to commit.